**Is a passing EFS storage test final, or does Anthropic check the bucket again later?**

It checks again. With Enterprise Frontier Safeguards (EFS, beta) customer-owned storage, the **Test setup** checks run once more the first time you pick the bucket for a workspace and save. Failed checks appear in a Claude Console dialog.

A refusal at that point might have one of two causes. Something may have changed after the test passed, namely a bucket setting, the bucket's KMS key, an IAM role, or an AWS organization policy. Alternatively, another Anthropic organization has used part of this setup. If your roles have fixed names, such as `anthropic-efs-ingest`, another organization's use of the AWS account also counts.